To judge a tuned Claude-powered app with their own eyes, reviewers need examples as well as an eval number. If the changes targeted how the app uses a tool, a useful example is a prompt that exercises that tool, run under the original version and under the version that won, with both conversations side by side. Two or three cases chosen this way, each matching a targeted behavior, make up the before/after transcript pairs in a `/claude-api hillclimb` final report.